# Troubleshooting: "New artifact" is grayed out on a Claude Enterprise plan

**Symptom.** On the web or in Claude Desktop, a user finds "New artifact" grayed out, with the tooltip "Contact your admin to request access to this feature." The same user may report that they were shared on an artifact as an Editor but can't edit it, or that they can't use artifacts installed as apps (beta).

**Likely cause.** The user is in a custom role that lacks the Artifacts capability. On Enterprise plans, custom roles let admins turn a feature on for particular groups, and a capability is one of those per-user switches. The Artifacts capability grants creating artifacts from chat on the web and in Claude Desktop, creating and publishing artifacts from Claude Code and Cowork, and sharing chat and Cowork artifacts within the organization. Apps have no capability of their own, so a role without Artifacts can't use them either.

**What still works.** The user can open artifacts shared with them, comment, and change their data, at whatever sharing level they were given, up to Contributor. A Contributor can use an artifact, save what they enter in it, and comment, but can't edit the artifact itself. An Editor share is capped at Contributor for these users, which explains the second complaint. Creating, editing, publishing, and sharing are all unavailable.

**Fix.**
1. Confirm that Artifacts is on in Organization settings > Artifacts. The organization setting is the main switch, and when a feature is off there, no custom role can grant it.
2. Turn on the Artifacts capability for the user's custom role.